**Q: Which settings can I count on seeing in every effective organization settings response from the Compliance API, whatever the organization?**

The HIPAA compliance setting and the Access Transparency setting are always included in the response from the Claude Compliance API's `GET /v1/compliance/organizations/{organization_id}/settings` endpoint.

Normally that endpoint omits any setting the organization's administrators cannot change, such as one controlled by Anthropic policy or one not available to the organization. Settings that report a compliance arrangement with Anthropic are exempt from that rule, and these two belong to that group. Each of them reports whether the arrangement is in place at the organization level.